**Q: Our designers have a fully custom meeting screen ready, so I figured we'd build that first in our iOS Zoom app and sort out joining afterwards. That's the recommended way round, isn't it?**

The recommendation runs the other way. The Meeting SDK iOS 5-Minute Preflight Runbook, in the partner-built Zoom plugin for Claude, advises choosing the default/full UI first and moving to a custom UI only after join/start is stable. Join/start here means joining or starting a meeting or webinar through the Zoom Meeting SDK. This advice belongs to the runbook's first check, confirming the integration surface, so the custom screen comes after a stable join/start on the default UI.